A C++ engineer at a trading-software vendor asks Claude Code to find callers of a function with a very ordinary name. The text search matches it everywhere, and most hits are unrelated.

Anthropic's May 14, 2026 article on large codebases addresses this with language server protocol (LSP) servers, the technology behind "go to definition" and "find all references" in IDEs. Grep for a common function name in a large codebase returns thousands of matches, and Claude burns context opening files to work out which one matters. With LSP running, Claude searches by symbol instead of by string. Only references to the same symbol come back, so the filtering is finished before Claude reads anything.

LSP is not automatic. She needs to install two things: a code intelligence plugin for her language and the matching language server binary. The Claude Code documentation covers the available plugins and troubleshooting.